A warehouse launch manager has an opening date for a new site and no workers hired yet. She wonders how quickly an entire building has been staffed with AI help. Anthropic's case study on Fountain, a frontline workforce management platform, gives one example. A major logistics customer used Fountain's Claude-powered agents to fully staff a new fulfillment center in under 72 hours. The same task previously took over a week. The study does not name the customer, and the result describes that one company. For context on what Claude does in Fountain's platform, Chief Product Officer Salim Jernite said it "enables real-time candidate screening, automated document generation, and sentiment analysis at a scale that wasn't possible before."